**Credential search in `build` (Anthropic Rust SDK)**

The builder's `build` method in the Anthropic Rust SDK (anthropics/anthropic-sdk-rust) looks for a credential when neither `ANTHROPIC_API_KEY` nor `ANTHROPIC_AUTH_TOKEN` is set. It takes the first one it finds, in this order:

1. The profile named by `ANTHROPIC_PROFILE`.
2. A workload identity configured through environment variables.
3. The active profile, where `ant auth login` saves a login by default.

The search does not run if the builder already has a credential, or if an `authorization`, `api-key` or `x-api-key` header is set with `default_header` or in `ANTHROPIC_CUSTOM_HEADERS`.